# Questions and answers: Claude Tag for ops and IT teams

*What is Claude Tag?*
It is Claude in Slack, mentioned as `@Claude`. Some of its work uses connections, which are tools an admin links for a channel.

*Can it handle our help channel before any tools are linked?*
Yes. Triage of requests needs no connection. In a support, ops, IT or other intake channel, Claude answers what it is able to, flags duplicate requests, routes what is left and rolls up the themes.

*Do we need an issue tracker for triage?*
No. An issue tracker is optional and is there for filing.

*People keep asking where a runbook or policy lives. Can Claude find it?*
It can when Google Drive, Notion or Confluence is connected. Claude looks up policies, runbooks and earlier decisions, and its reply says where the answer was found. Anyone can use this.

*We review documents against a checklist. Is that covered?*
The same three tools support it. Claude compares documents in the connected tool with a checklist or policy and posts a finding for each item. The use case is meant for ops, compliance and anyone who reviews against criteria.

*What about our on-call rotation?*
On-call and SRE teams have the *Watch monitors and alerts* use case. Claude looks over dashboards on a schedule and starts investigating alerts before someone requests it. A monitoring tool is required: Datadog, Sentry or PagerDuty.

*Which of these jobs is blocked without a connection?*
Document lookup, checklist review and monitoring each need their tool. Triage does not.